A desktop administrator at an architecture firm offers staff three Claude models in Claude Desktop on 3P via Amazon Bedrock Mantle. He needs proof that Auto mode will survive February 16, 2027, when Claude Code's built-in safety check ends and only the provider's review of Claude's actions remains.

The procedure for this is **Test Auto mode checks on one device**. He begins at the step **Start a Code session in Auto mode** and skips any instruction about the **Server-side Auto mode checks** setting, which does nothing with Mantle. He repeats the test for every model that users can select, so three runs in his case.

The diagnostic report gives the result. A model passes when the report contains a `verdict` line and contains no `no_verdict` line. All runs should be finished before the built-in check ends.